# Worked example: a new matter in the `litigation-legal` plugin

A litigator has installed the `litigation-legal` plugin from Anthropic's Claude for Legal repository and is opening a new matter. The order below is one illustration of how the plugin's agents can be combined.

She starts with Matter Intake, which gives each new matter the same uniform intake. It writes matter.md and history.md and appends to the log.

```
/litigation-legal:matter-intake
```

Next she issues a hold with the Legal Hold agent. The same agent can later refresh the hold, release it or report on it.

```
/litigation-legal:legal-hold
```

When a subpoena arrives, Subpoena Triage classifies it, scopes it and plans compliance.

```
/litigation-legal:subpoena-triage
```

With documents in hand, she runs the Chronology Builder, which builds or updates a chronology from declared sources and uploads. The Privilege Log Reviewer then makes a first pass over the privilege log. It makes the obvious calls and raises flags for attorney review, so she works through the flagged entries herself.

```
/litigation-legal:chronology
/litigation-legal:privilege-log-review
```

Before a witness is deposed, Deposition Prep builds an outline tied to case theory, with documents and impeachment. At the briefing stage, the Brief Section Drafter writes a section in house style that stays consistent with the case theory.

```
/litigation-legal:deposition-prep
/litigation-legal:brief-section-drafter
```

She treats each result as a draft. Under the repository's stated terms, a lawyer reviews, verifies and takes professional responsibility for anything that leaves the building.